A manga creator's agent is weighing a translation partner and wants to know whether the company thinks about paying authors or only about reaching more readers. She looks for a statement from someone senior.

At Orange, the manga startup that uses Claude to deliver English-translated digital manga, that statement comes from Rei Kuroda, VP of Studio Localization/Head of International Business. In Anthropic's case study of Orange, Kuroda said: "By developing a more efficient translation process, we aim to deliver all manga to everyone, creating a world where all can enjoy manga and ensuring creators receive proper returns for their work." The quote names one means, a more efficient translation process, and two ends: access for everyone and proper returns for creators. The agent should treat it as Orange's stated aim.